`system` in the Claude API TypeScript SDK accepts an array of text blocks, and that form is how a system prompt is cached manually. Manual caching means putting `cache_control` on a specific block, so the text block holding the prompt gets `cache_control: { type: "ephemeral" }` alongside its `type` and `text` fields.

```typescript
const response = await client.messages.create({
  model: "claude-opus-5-6",
  max_tokens: 16000,
  system: [
    {
      type: "text",
      text: "You are an expert on this large document...",
      cache_control: { type: "ephemeral" },
    },
  ],
  messages: [{ role: "user", content: "Summarize the key points" }],
});
```